**Q: I opened the HTML from the S&P Global earnings preview skill and every chart has its own script block. I'm guessing that stops one broken chart from taking down the rest?**

That is the reason the skill gives. `earnings-preview-single`, from the S&P Global plugin in Anthropic's financial-services repository, requires each chart helper call to sit in its own `<script>` tag wrapped in a try-catch block, so a bug in one chart does not prevent the other charts from rendering. Its example logs failures with `console.error`:

```html
<script>
try {
  createRevEpsChart('chart-rev-eps', [...], [...], [...], 'Revenue ($B)');
} catch(e) { console.error('Figure 1 error:', e); }
</script>
<script>
try {
  createMarginChart('chart-margins', [...], [...], [...]);
} catch(e) { console.error('Figure 2 error:', e); }
</script>
```